Amara's home-grown Model Context Protocol (MCP) client occasionally hangs. She traces it to a helper that waits for a reply after every message it sends, including messages that merely tell the other side something happened.

Those one-way messages have their own type in the MCP schema, version 2026-07-28. A `JSONRPCNotification` is a message that does not expect a response:

```ts
interface JSONRPCNotification {
  method: string;
  params?: { [key: string]: any };
  jsonrpc: "2.0";
}
```

It carries `jsonrpc: "2.0"`, a string `method`, and optional `params`. The difference from a `JSONRPCRequest`, the type that does expect a response, is that a notification has no `id` field. Amara splits her helper in two: requests get an `id` and a wait for the answer, while notifications are sent without an `id` and without waiting.